**What sort of office chores does Anthropic actually suggest handing to Claude in Chrome?**

Anthropic's examples for the Claude in Chrome extension include reporting, meeting preparation and competitor research. For reporting, Claude navigates an analytics dashboard, extracts the numbers you need and compiles a summary, with no exports or manual copying. For meetings, it reads your calendar, pulls context from email threads, flags which meetings need preparation and books rooms where they're missing; Anthropic suggests running this every evening. For competitor research, Claude in Chrome visits competitor sites to pull pricing, features and positioning, and Claude Cowork compiles the results into a formatted PowerPoint comparison deck.